**I added one tool to my Claude Managed Agents agent by sending an update with just that tool in `tools`, and now the other three are gone. I assumed it would append?**

Array fields aren't merged. On `POST /v1/agents/{id}`, `tools`, `mcp_servers` and `skills` are each replaced wholesale by whatever list you send, so a one-item `tools` array leaves the agent with one tool. To add a tool, send the full list: the three existing entries plus the new one.

Sending `null` or `[]` for any of these three fields clears it. Omitting the field entirely keeps the stored list. This body, for instance, removes all skills and all MCP servers while leaving `tools` untouched:

```json
{
  "skills": [],
  "mcp_servers": null
}
```